**I've been hunting for a DELETE call to take a co-editor off a Zoom Events event and can't find it. There has to be one, right?**

No DELETE operation for co-editors appears in the Zoom Events API inventory of the partner-built Zoom plugin, which lives in Anthropic's knowledge-work-plugins repository. The Co Editors tag has two operations, and both use the same path:

```
GET   /zoom_events/events/{eventId}/coeditors
PATCH /zoom_events/events/{eventId}/coeditors
```

The GET operation, `getCoEditors`, lists an event's co-editors. The PATCH operation, `coeditoractions`, is summarized as "Add or remove event co-editors", so that single call covers both adding and removing. Use `coeditoractions` for the removal you need.